**Tool runner or hand-written loop? Questions before streaming tools in Python**

*My app shows Claude's output token by token and uses tools. Must I write the loop myself?*

No. The tool runner in the Anthropic Python SDK streams too, when `stream=True` is passed to `client.beta.messages.tool_runner(...)`. The manual pattern is meant for code that needs per-token streaming with tools and does not use the runner. It wraps this call in `while True:`:

```python
with client.messages.stream(
    model="claude-opus-5-6",
    max_tokens=64000,
    tools=tools,
    messages=messages,
) as stream:
    ...
```

*What work comes with the manual loop?*

Three jobs fall to the application: validating tool inputs, acting on each stop reason, and appending turns to the history.

*How should the tools be declared?*

Give every user-defined tool `"eager_input_streaming": True`. A file writer is a good candidate, since its `contents` can be large. It is named `write_file`, described as "Write text to a file at the given path", and its `input_schema` is an object with two required string properties, `path` and `contents`. The flag sends the input as it is generated.

*Is the input still checked against that schema on the server?*

It is not. Eagerly streamed input skips server-side validation, so the client has to inspect it.

*What has to be true before a tool runs?*

A call passes three gates. The turn's `stop_reason` equals `tool_use`. The values in `block.input` have the expected types. Any file path supplied by the model resolves to a location inside the project root.

*Could the type check stand in for the path check?*

It cannot. A value such as `"../notes.txt"` is a string and satisfies the type check, yet it points outside the project.